Tomás, a freelance consultant, looks after the agent setup for a small architecture studio. The studio's MCP server is moving to a new address, and he wants to know whether he can simply point the stored OAuth credential at the new location.

He can edit the address, but the existing credential will not survive the edit. In the `anthropic_beta_vault_credential` resource of the Anthropic Terraform provider, the address lives in `auth.mcp_oauth.mcp_server_url`, a sensitive string giving the URL of the MCP server that the credential authenticates against. This argument cannot be updated in place. Changing it replaces the resource: Terraform destroys the credential and re-creates it. Tomás therefore plans the move as a replacement of the credential, and the line he edits is the URL below.

```terraform
auth = {
  mcp_oauth = {
    access_token_wo         = "example_access_token"
    access_token_wo_version = 1
    mcp_server_url          = "https://example-server.modelcontextprotocol.io/sse"
  }
}
```